# How to Verify a Zoom Webhook in Express.js

These steps follow the quick-start handler in `setup-zoom-webhooks`, a skill of the partner-built Zoom plugin for Claude in anthropics/knowledge-work-plugins. Verification means recomputing a request's signature with the webhook secret and comparing it with the signature that the request carries.

**1. Keep the raw body.** Signature verification should work on the body as received and avoid re-serializing the JSON. The `verify` callback of `express.json` stores the buffer on the request:

```javascript
const crypto = require('crypto');

app.use(require('express').json({
  verify: (req, _res, buf) => { req.rawBody = buf; }
}));
```

**2. Read both headers.** Inside the `POST /webhook` handler, the signature comes from `x-zm-signature` and the timestamp from `x-zm-request-timestamp`. The check needs both values.

**3. Build and hash the signed string.** The string has the form `v0:{timestamp}:{body}`. Its HMAC-SHA256, keyed with the webhook secret, is written as a hex digest.

**4. Compare.** The signature header must equal `v0=` followed by the hash.

```javascript
const signature = req.headers['x-zm-signature'];
const timestamp = req.headers['x-zm-request-timestamp'];
const body = req.rawBody ? req.rawBody.toString('utf8') : JSON.stringify(req.body);
const payload = `v0:${timestamp}:${body}`;
const hash = crypto.createHmac('sha256', WEBHOOK_SECRET)
  .update(payload).digest('hex');

if (signature !== `v0=${hash}`) {
  return res.status(401).send('Invalid signature');
}
```

`JSON.stringify(req.body)` is only a fallback for the case in which no raw body exists.

**5. Respond.** A mismatch ends the request with HTTP 401 and the text "Invalid signature". When the values match, the handler takes the `event` and `payload` fields from the JSON body, logs the event name and answers with `res.status(200).send()`.